**I put a "must" rule in `.claude/claude-security-guidance.md` and Claude Code still wrote a file that broke it. I thought the security-guidance plugin enforced those.**

It doesn't enforce them. Rules in that file are guidance for the plugin's reviewer, the separate Claude call that examines changes at the end of a turn and on Claude's commits and pushes. They are not deterministic guardrails. When the reviewer notices a violation, it surfaces as a finding for Claude to fix, but the write is not blocked, and there is no guarantee that every violation is caught.

If a rule must hold without exception, pair the plugin with hard enforcement: a hook that blocks the edit, or a CI check.